The role intake reference of the job-post-builder skill, part of Anthropic's Small Business plugin, sets out how Claude should ask the user about a role to be filled. Whatever is genuinely missing is to be requested in one grouped message, not one question at a time. When the user has already supplied most of the details, including a stated preference like "send it to DocuSign", Claude is told to extract that information and confirm it rather than ask again.